**`git pull` and the base branch on third-party deployments**

`git pull` is the command for updating the checked-out base branch when Claude Desktop runs on a third-party deployment:

```
git pull
```

It is needed because v5.1231.0 (2026-11-10) changed the app on those deployments to stop updating that branch in the background after it makes a worktree for a Code session.